Amadou directs a farming cooperative program with field officers in Dakar, Accra, Abidjan and Lagos, and a partner office in Casablanca. He wants the officers to write their monthly reports with an AI assistant, but one of them searched for "Ivory Coast" in the availability list and found nothing.

The country is supported: Claude's list names it Côte d'Ivoire. In North and West Africa, Claude can be accessed in Algeria, Benin, Burkina Faso, Cabo Verde, Côte d'Ivoire, Egypt, Gambia, Ghana, Guinea, Guinea-Bissau, Liberia, Mauritania, Morocco, Niger, Nigeria, Senegal, Sierra Leone, Togo and Tunisia. That covers all five of Amadou's sites. In the Claude Help Center article "Where can I access Claude?", Côte d'Ivoire sits between Italy and Jamaica, which is where his officer should look.